**Catching every built-in tool result in a session thread (Amazon Bedrock)**

A client that checks for only one event type can miss the result of a built-in tool call when it reads session thread events from the beta Managed Agents API for Amazon Bedrock. The same warning covers the listing endpoint and the streaming endpoint:

```
GET /anthropic/v1/sessions/{session_id}/threads/{thread_id}/events
GET /anthropic/v1/sessions/{session_id}/threads/{thread_id}/stream
```

Anthropic's instruction is to "handle both" forms in which such a result can arrive. Those forms are the `user.tool_result` event and the `agent.tool_result` event.